Shipping a California sanity check to an Illinois clinic is the silent failure that Anthropic's legal-clinic plugin (claude-for-legal repository) sets out to prevent. When a clinic's jurisdiction has no file of typical deadline ranges, the supervisor is told at cold-start that tracking still works but plausibility checks do not, and the California table must not be substituted. A supervisor who acknowledges this and carries on gets entries that all bear `warnings: no-plausibility-band`, and should review those dates as unchecked. This hard stop is part of the `deadlines` skill.